# Self-Test: True or False on Claude's Web Fetch Tool

Each statement concerns the web fetch tool, with which Claude retrieves webpages and PDFs through the API.

**1. Claude can compose a new URL in its reply and then fetch it.**
False. A URL must already have appeared in a user message, a client-side tool result, or a prior web search or web fetch result. One that exists only in Claude's output is off limits. This rule reduces the risk of data exfiltration without eliminating it.

**2. A link that a client-side tool returns can always be fetched.**
False. If the link appears to contain a credential, such as a password or an API key, the fetch is blocked unless the same credential is present in the system prompt or in the text of a user message.

**3. Every Microsoft Foundry deployment supports the same web fetch versions.**
False. Anthropic-hosted deployments support all of them. Azure-hosted ones are limited to `web_fetch_20250910`, with no response inclusion, cache bypass or dynamic filtering (trimming fetched content with code).

**4. Web fetch runs on more than Anthropic's own API.**
True. Besides the Claude API, it is available, with and without dynamic filtering, on Claude Platform on AWS, Claude Models on Google Cloud (Anthropic managed) and Microsoft Foundry, subject to the Azure limit above.

**5. Claude Mythos Preview has web fetch on Microsoft Foundry.**
True. For that model, the tool is available on the Claude API and Microsoft Foundry.